**Q: We registered our app with Anthropic for Linked billing. Is that everything on the vendor side, or am I missing a piece?**

That's one of two pieces. To let customers pay for Claude usage through their own Claude organization with Linked billing, you need:

1. An OAuth app, the registration you already made, which gives your product its client ID.
2. An identity provider that issues tokens to your back end.

The second piece is how your server can authenticate its requests to `auth.claude.com`: it presents a token from your identity provider through Workload Identity Federation, and any OpenID Connect issuer works. Separately, each customer needs a Claude organization that pays Anthropic directly. Linked billing is part of Claude Platform OAuth, a Beta Service whose details can change.